**Choosing how to control thinking on Claude Opus 4.6**

Claude Opus 4.6 arrived on the Claude API on February 5, 2026, aimed at complex agentic tasks and long-horizon work. Developers coming from earlier models meet three changes in how they steer its output.

The first concerns the thinking mode. Manual thinking, where a request sets `type: "enabled"` and supplies a `budget_tokens` value, is deprecated on Opus 4.6. Anthropic recommends adaptive thinking for this model, which is configured like this:

```
thinking: {type: "adaptive"}
```

The second change answers the question that follows from the first: how do you control thinking depth once `budget_tokens` is deprecated? The effort parameter takes over that job on new models. Effort governs token usage by letting you trade a more thorough response against a more efficient one. It first appeared in beta for Claude Opus 4.5 on November 24, 2025. On the day Opus 4.6 launched, effort gained support for that model and stopped requiring a beta header.

The third change removes a technique. Prefilling means writing the beginning of the assistant's message yourself so that the model continues from it. Claude Opus 4.6 does not support prefilled assistant messages, so an integration that relies on them has to be reworked before it moves to this model.

Speed is set separately from thinking. Fast mode, released in research preview for Opus 4.6 on February 7, 2026, uses the `speed` parameter to generate output tokens up to 2.5x as fast. It carries premium pricing, and at launch access went through a waitlist.